The RailCore plugin for Claude has two parts: a connection to the RailCore server and a set of three skills. The skill `plan-train-journey` is for planning a journey, `travel-day` is for the day of travel itself, and `track-my-trip` is for tracking a trip. All three concern Indian Railways trains, the subject of the plugin's live answers.